**Two questions for teams running Claude on Bedrock**

Which region does this deployment actually use, and does any code read invocation metrics from the stream? Both need answers before adopting the `anthropic` Python SDK 1.x. Unknown Bedrock event types are now skipped, the one known case being `amazon-bedrock-invocationMetrics`, so filters for that frame can be deleted and consumers of it lose the data. With no discoverable region, `AnthropicBedrock()` and `AsyncAnthropicBedrock()` raise `ValueError`. Supply the real value through `AWS_REGION` or `aws_region=`, and hardcode `"us-east-1"` only if the owner confirms that the old default was in use.

```python
client = AsyncAnthropicBedrock(aws_region=confirmed_region)
```